**`DISABLE_AUTO_COMPACT`**

`DISABLE_AUTO_COMPACT` is an environment variable that turns off Claude Code's auto-compact, the automatic compaction of a conversation as context fills, for a single session. It is the per-session counterpart to the `autoCompactEnabled` setting. Neither one can undo the other's off state: when the variable disables auto-compact, `autoCompactEnabled` set to `true` doesn't bring it back, and when the setting is `false`, the variable can't re-enable it.